**Briefing: limits and records for `/disable` in legal-builder-hub**

The `disable` skill belongs to legal-builder-hub, the plugin for discovering and installing community legal skills in Anthropic's claude-for-legal GitHub repository. It turns off an installed community skill by renaming files. This briefing covers the instructions that govern Claude when it runs the command.

**Where the procedure lives.** The `disable` skill runs the `disable` workflow from `skill-manager`, a reference skill that holds the detailed uninstall, disable and re-enable workflows, against the named skill. Claude is told to load `skill-manager` before doing substantive work.

**What may be disabled.** The first safety rule reads "Only disable community skills installed through this hub." To establish that, Claude is told to consult the install log and the installed table in CLAUDE.md, which is the same check that uninstall applies.

**What may never be disabled.** The second rule is "Never disable a first-party plugin's skill." Those skills are off-limits to the command.

**User consent.** The third rule is "Confirm before renaming." Claude is instructed to show the user the paths involved and to obtain an explicit `yes` before any file name changes.

**The record.** Each disable action is logged to this file:

```
~/.claude/plugins/config/claude-for-legal/legal-builder-hub/install-log.yaml
```

The install log thus plays two parts for this command: it is consulted beforehand to check that the skill came through the hub, and the disable action is written to it.